The Compliance API's messages route for remote sessions returns the conversation from one session that ran in the cloud. Send a GET with the session ID in the path, the Compliance Access Key in `x-api-key`, and the `anthropic-version` header:

```bash
curl --fail-with-body -sS \
  "https://api.anthropic.com/v1/compliance/apps/sessions/remote/cse_01WpQrStUvXyZaBcDeFgHjK6/messages" \
  -H "x-api-key: $ANTHROPIC_COMPLIANCE_ACCESS_KEY" \
  -H "anthropic-version: 2026-10-21"
```

Access is limited to Claude Enterprise organizations, and coverage of some products is in beta. The key needs the `read:compliance_user_data` scope. An Admin API key (`sk-ant-admin01-...`) does not work here and receives 403 Forbidden.